**Worked example: an erasure request from a customer who keeps their account**

An end customer of your product asks you to erase their data but continues using the product. Their Claude Platform user profile, `uprof_011CZkZCu8hGbp5mYRQgUmz9`, is attached to one workspace that holds files and message batch results.

The overall plan is replacement: a new user profile, requests switched to its ID, and the old profile deleted at the end. Had you offered this customer zero data retention (ZDR), the rules for replacing a user profile would come first.

You can't point the existing workspace at the new profile, because a workspace's attached profile can't be changed. You therefore set up a second workspace for the new profile and move the customer's requests to it. The files stay behind, since data doesn't move between workspaces.

Next comes the old workspace's content. Deleting the profile would erase `name`, `external_user_details`, `metadata`, and the other details you supplied, but it wouldn't touch the workspace or anything stored in it. Archiving wouldn't delete the files or batch results either, and it would end your ability to download or delete them. So you take out what you still need and delete what must be erased while the workspace is still active.

You then archive the old workspace, which stops its requests permanently, and call `DELETE /v1/user_profiles/{id}`, which also can't be reversed. Anthropic's trust and safety records about the old ID remain.